**I'd like to keep my repo's folder layout in the sandbox. Should I get the agent to mkdir the folders before I mount files into them?**

No preparation is needed. When Claude Managed Agents (beta) mounts a file in a session sandbox, the parent directories in its `mount_path` are created automatically. Just write the nested path you want, as in this `resources` list for the Python SDK:

```python
resources = [
    {"type": "file", "file_id": "file_def456", "mount_path": "/config.json"},
    {"type": "file", "file_id": "file_ghi789", "mount_path": "/src/main.py"},
]
```

The `/src` folder for the second entry is made for you. Mount paths sit beneath the session's uploads directory, so the agent finds that script at `/mnt/session/uploads/src/main.py` and the config at `/mnt/session/uploads/config.json`.